A staff accountant opens a page listing ledger mismatches, clicks a blue button on one row, and then checks whether the ledger has already changed.

It has not. In the dashboard from the tres-recon-gaps skill, part of the TRES Finance plugin for Claude Code, the last column of each row holds two buttons: **↳ Plug** (blue) and **⟳ Auto-fill** (purple). Clicking either one copies a ready-to-paste prompt to the clipboard and shows the toast "Prompt copied — paste it in the Claude chat to resolve this gap."

The HTML makes no HTTP requests and serves purely as a display interface. All mutations, meaning the operations that change data, happen in Claude after the user pastes the prompt. To resolve the gap, the accountant switches to the Claude chat and pastes what the button copied.